Claude Opus 5 has a knowledge cutoff of May 2026, which means that it was trained on data up until that month. This is later than the January 2026 cutoff of Claude Sonnet 5 and Claude Fable 5. Claude Opus 5 may not be aware of events or information from after May 2026, and it may not have accurate information when asked about them.